Olu runs an internal workshop and wants every participant's Claude Code session to start from the company's instructions alone, without the repository's notes or anyone's personal ones. The built-in agents-md mod offers this as the `managed-only` value of its `instructionFiles` option:

```json
{
  "pluginConfigs": {
    "agents-md@builtin": {
      "options": { "instructionFiles": "managed-only" }
    }
  }
}
```

The value belongs in user settings, `--settings` or managed settings; a project's `.claude/settings.json` is not read for plugin options.

In this mode the mod's hook on `prompt.context`, the event that hands plugins the instruction files, matches when a file of kind `project`, `local` or `user` is present and answers the list without those kinds. The organization's managed `CLAUDE.md` and the engine's memory stay. Olu should expect one exception: the engine's nested `CLAUDE.md` attachments on `Read` are not an event yet and still arrive.